Two companies want to send patient data to the Claude API. A small physical therapy app is happy with standard terms and wants to launch soon. A hospital network's lawyers insist on editing the contract.

Both need HIPAA readiness, the arrangement for processing protected health information with a signed Business Associate Agreement (BAA) and a HIPAA-enabled organization. There are two ways to set it up.

The therapy app, if its organization is eligible, can enable HIPAA readiness directly in the Claude Console by reviewing and executing Anthropic's standard BAA.

The hospital network requires a negotiated BAA, so it should work with its account team. For a negotiated or custom BAA, the Anthropic sales team is the contact, and Anthropic executes the BAA and enables HIPAA readiness for the organization.